**If my gateway does the rewriting and the customer's stored messages never change, whose history counts? And can I keep the resulting error out of their sight?**

The rewritten version counts. When other people's Claude API requests pass through your library, proxy or gateway, your rewrites are changes to their history. On Claude models with preserved thinking, altering the system prompt, the tools or an earlier message can invalidate later thinking, so the request fails the prefix check and can get a 400 error. Customers are poorly placed here, because they might have no means of seeing or fixing edits made inside your code. For that reason, let the 400 error reach them instead of hiding it. Should your gateway recover on a customer's behalf, tell them that it did.